Tomás, a backend engineer, upgrades everything by habit. On day one of the Claude Academy course "Building with the Claude API," he plans to swap in the latest Python package and a more recent model, reasoning that newer is always safer.

For this course the upgrade would work against him. The lessons are written for the model `claude-haiku-4-5` and for the `anthropic` Python package below version 1, and he should keep both until the course is finished:

```bash
%pip install "anthropic<1" python-dotenv
```

```python
model = "claude-haiku-4-5"
```

The reason appears in later lessons. They teach settings such as temperature and prefilled assistant messages, and newer models and package versions reject those settings. Staying on `claude-haiku-4-5` and `anthropic<1` lets Tomás run those exercises as they are written.